Managing repetitive requests and empowering customers to serve themselves were the goals behind the modernization of customer experience operations at Humach, a company that uses Claude in Amazon Bedrock. Reaching them called for real-time insights into customer interactions and an enhanced digital agent layer. The Claude customer case study on Humach credits the recognition of this need to the company's Chief Product Officer, Bruce Sharpe.